Choosing a tool for a Claude Platform agent starts with the narrower options. If the text editor and bash, web fetch or browser use already cover the task, they are the better pick. The most general option is held back for cases where no other tool fits, since it is also the slowest: after a batch of actions, Claude usually has to see a fresh screenshot. That general but slow option is the computer use tool.